Tomás runs servers for a regional library network. He wants one Claude Code rule that inspects shell commands and another that inspects what his colleagues type as requests, and he needs to know what each piece of text is called.

The hookify plugin, in Anthropic's claude-plugins-official repository, ties each rule to an event type, and each event exposes its own field for a rule's conditions to check. Bash events, which fire on Bash tool commands, expose `command`, the bash command string. Prompt events, which fire when a user submits a prompt, expose `user_prompt`, the user's submitted prompt text. Stop events, which fire when Claude wants to stop, use general matching on session state.

His shell rule pairs `event: bash` with a condition like this:

```yaml
conditions:
  - field: command
    operator: regex_match
    pattern: chmod\s+777
```

The second rule pairs `event: prompt` with `field: user_prompt`.